Devin's Opus 5 traffic was being moved to Claude Fable 5.1 on launch day, according to the customer behind Devin in a testimonial on the Claude Platform page. Its reason was that Fable 5.1 "matched or edged out Fable 5" in its testing at a lower cost per task. The customer also said that the new cache read pricing finally made a Fable-class model economical for workloads it had kept on Opus, beginning with code review.